Creating a session first and filling in its metadata later is a pattern that can break on a self-hosted Claude Managed Agents server. Adding a key through an update returns `400` when that key is one the server forwards to get short-lived gateway tokens, and so does changing or removing it. For this forwarded session metadata, include the values in the request that creates the session.